### Matching a Go module path to Claude API version `2026-10-21`

**Question:** A teammate's ticket says only "be on API version 2026-10-21." What goes in my `go get` line?

**Answer:** Install version 2 of the Anthropic Go SDK. Release 2.0.0 is the first one whose requests to the Claude API use `2026-10-21`, and it has its own module path ending in `/v2`:

```bash
go get github.com/anthropics/anthropic-sdk-go/v2
```

Import that same path in your code, where the package is named `anthropic`:

```go
import (
	"github.com/anthropics/anthropic-sdk-go/v2" // imported as anthropic
)
```

Releases before 2.0.0 don't use `2026-10-21`, so check that the `/v2` suffix is present. The library requires Go 1.25 or later.